An organization may run MCP servers on its private network and want Claude to use them while keeping inbound ports closed and leaving those services off the public internet. Anthropic's feature for that situation is MCP tunnels, which it made available as a research preview in May 2026. With a tunnel, Claude connects to the privately hosted servers, and neither an opened inbound port nor public exposure is needed.